Sharing your existing user profiles with a cloud account can still be under way even though the link is already in place. The Verification Portal for Claude Platform distinguishes two cases. While Anthropic is still doing the sharing, the account shows **In progress**, and you simply wait. If the sharing has stalled, the account remains linked and shows **Taking longer than expected**; a status that stays that way is your cue to contact Anthropic support or your account team.